After a merger, a furniture retailer's order assistant is moving from Microsoft Foundry to Google Cloud. It answers in Spanish and Korean, and the developer asks whether anything language-related has to be enabled, or could be lost, in the move.

Nothing does. Claude's multilingual support has stable status on the Claude API, Amazon Bedrock, Amazon Bedrock (bedrock-runtime), Claude Platform on AWS, Claude Models on Google Cloud (both Anthropic managed and Google managed), and Microsoft Foundry. It is available on every model and always on in the Messages API.

One difference applies to agents: multilingual support through Managed Agents is listed for the Claude API, Claude Platform on AWS and Anthropic-managed Google Cloud, while the other platforms list the Messages API only.

Claude is particularly strong at zero-shot tasks across languages, meaning tasks given without worked examples. The developer still tests both languages before switching over.